Having opted an AWS account in and set its retention mode to `none`, a company on Amazon Bedrock still shouldn't tell its end customers that zero data retention (ZDR) covers them. It also waits before routing eligible end customers' requests to that account. What comes first is confirmation from the company's Anthropic account team that ZDR is on. The traffic move follows, and together they form the last setup step, named "Confirm access and send traffic".